**Credential helper in Claude Desktop on 3P**

A credential helper is an executable that you supply and place on the user's machine. Its job is to print a short-lived inference token to stdout. Claude Desktop on 3P launches the helper each time the app needs a credential for the configured inference provider, then keeps the output in a cache for a period that you can configure. Once that credential expires, the app runs the helper again to obtain a new one.